Between the points that kill a deal and the points worth giving away sits a middle group. A procurement counsel at a university press, negotiating with a printer, wants to know what belongs there and how hard to push.

In the `/review-contract` skill, from the Legal plugin in Anthropic's knowledge-work-plugins repository, a three-tier Negotiation Priority Framework calls this group Tier 2, Should-Haves (Strong Preferences). These issues materially affect risk but have negotiation room. The skill lists four:

- Liability cap adjustments within range.
- Indemnification scope and mutuality.
- Termination flexibility.
- Audit and compliance rights.

Tier 2 ranks below Tier 1 Must-Haves, which the organization cannot proceed without resolving, and above Tier 3 Nice-to-Haves. The skill's strategy is to secure Tier 2 wins by trading Tier 3 concessions. Qualified legal professionals should review the analysis before relying on it, since the plugin does not provide legal advice.